**Q: How do I give a Claude model a fixed allowance to work within?**

Use task budgets, the Claude API feature for giving a model an explicit budget. Two conditions apply: task budgets are in beta, and the model you call has to be one that supports them, so confirm support for your model first.

Task budgets are separate from context awareness, in which the API automatically injects tags telling the model how much of its context window remains. Those tags go only to Claude Sonnet 4.5 and Claude Haiku 4.5. Any other Claude model receives no such tags, which leaves task budgets, where supported, as the way to state a budget explicitly.